**Claude Approvals claims my file "is not YAML"**

*It's literally named approvals.yml, yet Claude Approvals refuses it with "this is not YAML". I've stared at it for ten minutes and it looks fine to me. Any ideas?*

The message names a line, so start there. Near that line, look for a quote that never closes, a bracket that never closes, or a tab character. A tab is easy to miss by eye, and the policy file should be indented with spaces. Claude Approvals is the check on GitHub pull requests that reports who still has to approve, and it can't use any part of a policy file that has a refusal, so this syntax error takes the whole file out of use until you correct it.